Learners in a Spanish-practice app type a sentence and expect the tutor's whole correction. The developer posts the sentence, saves it to the database, then subscribes to updates, and has added a retry button for the times when part of the reply never shows.

The order is the problem. A Claude Managed Agents event stream delivers only events that occur after it opens, so anything the agent emits before then is not delivered on it. With the TypeScript SDK, open the stream first and send the `user.message` while it is live:

```typescript
const stream = await client.beta.sessions.events.stream(session.id);
await client.beta.sessions.events.send(session.id, {
  events: [{ type: "user.message", content: [{ type: "text", text: "Correct this: Yo es cansado." }] }],
});
```

Reading starts with `for await (const event of stream)`. Because a stream can fail, or end with no error before the turn is over, the app reconnects until it reads the status that ends the turn.